Riders of a bike-share service report broken bikes by text, and a small script asks the Claude API to sort each report as brakes, tire, chain or other. The request names a model and passes the text; it sets neither `thinking` nor `effort`. The developer assumes that leaving both out is cost-neutral.

Omitting them hands the decision to the model's defaults, which affects cost in two ways. If the default runs thinking, those tokens are an output-token line item hidden behind the short visible label. And since default effort differs by model, an unset `effort` can run a level higher or lower after a model change.

The developer looks up what this exact model does with both omitted, in current documentation or the live Models API. Where the response carries it, `usage.output_tokens_details.thinking_tokens` meters thinking spend directly.